**Q: I scripted my connector's file upload test with `claude -p`. No file moves and there's no error. What did I miss?**

Print mode (`claude -p`) is a known cause of that symptom in Claude Code. Start an interactive session instead, and ask Claude there to send the file to the tool on your MCP server.

If an interactive session is just as silent, you may be signed in to another organization. Run `/status` at the Claude Code prompt to check, then sign in with the account that you added the connector to. Neither problem produces an error message, so check both whenever a connector upload or download does nothing.